# Recall Drill: Four One-Line Tasks in OpenTelemetry for Claude and TypeScript

Write each line from memory, then compare it with the answer.

### Task 1: Print spans in the terminal

Build a `TracerProvider` from `@opentelemetry/sdk-trace` that shows Anthropic TypeScript SDK spans on the console.

```typescript
const provider = new TracerProvider({
  spanProcessors: [new SimpleSpanProcessor({ exporter: new ConsoleSpanExporter() })],
});
```

Check two details. `spanProcessors` is an array, and `SimpleSpanProcessor` takes an options object whose `exporter` property holds the exporter.

### Task 2: Give that provider to one client

```typescript
const client = new Anthropic({ openTelemetry: { tracerProvider: provider } });
```

The field is named `tracerProvider`, and it sits directly inside the constructor's `openTelemetry` object.

### Task 3: Create a client that is not traced

```typescript
const quietClient = new Anthropic({ openTelemetry: false });
```

The whole option is replaced by the boolean `false`, which turns OpenTelemetry tracing off for that client.

### Task 4: Carry trace context on a request made without the SDK

A script calls the Claude API over raw HTTP and keeps its request headers in `headers`. Add the active span's trace context to them.

```typescript
new W3CTraceContextPropagator().inject(context.active(), headers, defaultTextMapSetter);
```

This line relies on `@opentelemetry/core` and `@opentelemetry/api`. It applies whenever the Anthropic SDK is absent, which includes requests sent through some other client, because the calling code is then responsible for the headers.

Tasks 2 and 3 show the two forms that the constructor option accepts: an object of settings, or `false`.